An operations manager has let Claude's sessions call AWS as her proxy's own identity, and she wants a second barrier in case a session reaches for a secret store. Claude Code's self-hosted Agent Proxy offers one: the `SELF_HOSTED_AGENT_PROXY_BLOCK_DANGEROUS_CLOUD_CALLS` environment variable.

It adds blocks on sessions' calls that can expose secrets, cloud credentials, or the proxy's machine. It applies to calls that use a secrets file entry with `identity: aws_credentials` or `identity: gcp_access_token`, and in part to a `gcp_id_token` entry. The variable is empty by default and blocks none of these calls, so she has to set it and restart the proxy.

The blocks are best effort. She still treats the identity's AWS permissions as the real limit, as she would Google Cloud roles on that platform.